**How to enable the advisor tool on a Messages API request**

Follow these steps when an existing Claude Messages API integration needs an advisor. An advisor is a higher-intelligence model that the executor, the faster model doing the task, can consult mid-generation for a plan or a course correction.

1. **Confirm the API and platform.** The Messages API carries the advisor tool in beta on the Claude API, on Claude Platform on AWS and on Claude Models on Google Cloud (Anthropic managed). On Google Cloud it is the only API listed. Managed Agents support is listed for the Claude API and Claude Platform on AWS, also in beta.

2. **Send the beta header.** A beta header opens access to an experimental feature or a new model capability before it joins the standard API. The one required for this tool on the Messages API is:

   ```
   advisor-tool-2026-03-01
   ```

3. **Add the tool.** Put an advisor tool, with the advisor model, in the request's `tools`. Its type is:

   ```
   advisor_20260301
   ```

   The two strings look alike but do different jobs. The hyphenated one is the beta header, and the one with the underscore is the tool type. The tool also takes `max_uses`, `max_tokens` and caching options.

4. **Note which data terms now apply.** The request has become `/v1/messages` with the `advisor` tool, which is the sole endpoint named under the advisor tool's data handling terms. Under those terms it is eligible for zero data retention, with restrictions for Covered Models such as Claude Opus 5.6, and it is not eligible for HIPAA.

During the run, the executor emits a `server_tool_use` block, Anthropic runs the advisor server-side, and the guidance returns in an `advisor_tool_result`.